Rafael leads a small web team that is about to move Claude Code onto the company's AWS account through Amazon Bedrock. One habit on his team is asking Claude Code to search the internet for a library's recent changes while coding, and he is listing which habits will survive the move.

That one will not carry over in the same form. WebSearch, Claude Code's web search tool, is not available on Amazon Bedrock. Once the team enables Bedrock with `CLAUDE_CODE_USE_BEDROCK=1`, a workflow that depends on WebSearch has no such tool to call, and its absence is a limit of this setup, so there is no misconfiguration to chase. Rafael marks search-dependent steps as something developers must handle another way. His migration notes also record a second difference on Bedrock: `/logout` is unavailable, since AWS credentials handle authentication.